**Q: How can I tell from a refusal that my fallback model was merely out of capacity?**

Read `stop_details.recommended_model`. Under server-side fallback, the beta in which the Claude API retries refused requests on another model, a fallback model that is rate limited or overloaded doesn't pass its 429 or 529 error to you. The response is the previous model's refusal, no later entry in `fallbacks` runs, and `recommended_model` names the model that was rate limited or overloaded.

Suppose `claude-fable-5` declines and `claude-opus-4-8` is overloaded. You receive the `claude-fable-5` refusal with `claude-opus-4-8` as the recommendation.

A workspace rate limit of 0 is the exception. When that is what blocks the fallback model, the refusal still stands, but `recommended_model` is `null`.